**How IT controls what gets built and who uses it**

Control over what gets built and who uses it stays with IT on a platform where anyone at a company can create internal apps, workflows and AI agents. The platform's Claude Marketplace listing, under the heading "Stay governed by IT", credits this to SSO/SCIM (single sign-on and System for Cross-domain Identity Management), permissions set per tool, and access based on roles. The product with these controls is Major.